`claude_project_id` uses up one of the five dimensions that the Usage and Cost Analytics API allows in `group_by`. Project tags use none. This grouping therefore counts as two dimensions, not three:

```
group_by[]=claude_project_id
group_by[]=cost_type
group_by[]=tags.claude_project[cost_code]
```

The parameter is `group_by[]` in cURL, `groupBy` in Java and PHP, and `GroupBy` in C# and Go. Grouping by project or project tag is in beta under `analytics-usage-cost-2026-08-24`.